**One homepage edit, more than one domain to prove**

After changing only the homepage of a live Linked billing app, a developer may be asked to prove a redirect URI's domain as well. Homepage and redirect URI edits, and no others, make the Claude Console review every domain on the app, edited or unedited, and list those lacking coverage from the organization's proven domains. Proving each listed domain also permits redirect URIs that are off the homepage's domain. The request appears as **Prove your domain** in the Claude Platform OAuth beta, except for organizations with invoiced billing.